**Quick one: does PR Steward only leave review comments? I assumed it was a reviewer bot.**

It changes code. In a repository where PR Steward is on, it pushes commits to pull requests in order to address the feedback reviewers left. It also tries to get failing checks passing and tries to resolve merge conflicts. Those two are attempts, so a fix isn't guaranteed.

When it begins depends on a setting you pick for each repository. PR Steward can start on its own, or it can wait until a person asks for it. One repository can therefore run it automatically while another has it start only on request.